Does every OAuth value on an MCP tunnel connector in Claude Enterprise have to be reachable by Claude or a browser? One does not. The authorization server's identifier serves Claude for validation, with no network call to that address, so it can name a private host like `https://sso.example.corp:8443`. Copy it from the server's metadata, where it is the same `https://` identifier that the tokens carry, and enter it in the **Issuer** field of **Tunnel OAuth configuration**, the connector setting that holds the sign-in URLs.